Anthropic does not actively set out to use personal data when it trains Claude models. Its training data may still include some personal data incidentally, because a large amount of the data on the Internet relates to people. Where personal data is present in the training data, Anthropic uses it for a single purpose, which is helping its models learn about language and about how to understand language and respond to it.